**Delete chat at a glance**

Delete chat is the Claude Enterprise Compliance API endpoint that erases a claude.ai chat together with its messages and any files attached to those messages. The chat cannot be restored, and list responses no longer include it. For a chat in the unified Claude experience, where a chat can continue in a session in the cloud, the call also deletes the cloud sessions started for that chat. Sessions that those sessions went on to start are not deleted.